**Matching a financial data need to a Claude integration**

An analyst who wants S&P Global market data, or information on business relationships, should point Claude to the Kensho integration, whose coverage of that data is comprehensive. When the work depends instead on SEC filings and fundamentals, the integration with that focus is Daloopa. Claude's financial integrations do not all return the same kind of data, so the type of information needed determines which name belongs in the request.